After moving from Claude Sonnet 5.5 to Claude Sonnet 5.6, a Messages API request that switches thinking off fails with this 400 `invalid_request_error`:

```text
"thinking.type.between_tools" is not supported for this model. Use "thinking.type.adaptive" and to minimize thinking, set "output_config.effort" to "low".
```

The cause is the leftover setting `thinking={"type": "between_tools"}`. Code arriving from a model such as Claude Sonnet 5 hits the equivalent error through `thinking={"type": "disabled"}`. In both cases the fix is adaptive thinking combined with `low` effort.